A systems administrator is switching off Claude Code's experimental JavaScript-driven tool calls for her company. She has edited the managed settings file and is about to close the ticket when a colleague points out that the file also sets a policy helper, which outputs its own settings objects.

The ticket isn't finished. The feature being blocked is Code Mode, and when the MDM policy or managed settings file sets a policy helper, the block has to appear in the helper's output too. She adds `CLAUDE_CODE_EXPERIMENTAL_CODE_MODE` with the value `0` to the `env` block of each `managedSettings` object that the helper already outputs:

```json
{
  "env": {
    "CLAUDE_CODE_EXPERIMENTAL_CODE_MODE": "0"
  }
}
```

This is in addition to the entry in the `env` block of the policy or file itself, not a replacement for it.